**Resumable Messages and the 60-minute question**

Resumable Messages, in beta on the Claude API (header `resumption-2026-10-08`), can pause a turn when a response reaches the server timeout and return a resumption token for a later request. The server timeout can be shortened, and that is the advised step if a request can't run for 60 minutes: the turn then pauses sooner. A related setting sits on the client side. If the client limits the time of a whole request, that limit should equal or exceed the server timeout, so that the client waits for the response.